**`auto_stop` when the loop launches sandboxes**

`auto_stop` (TypeScript: `autoStop`; Go: `AutoStop`) defaults to true, which makes the SDK work poller post a stop signal for a work item once your loop body finishes with it. In Claude Managed Agents self-hosted sandboxes (beta), set it to false when your loop launches a sandbox for the item and moves on. The values are `False` in Python, `false` in TypeScript and `param.NewOpt(false)` in Go. The worker inside the sandbox must then post the stop when the session's work ends. The CLI command `ant beta:worker run` and the `EnvironmentWorker` method `handle_item()` both do so.